The fast mode multiplier is how Claude prices requests sent with `speed: "fast"`: the model's standard rates are multiplied to reach the premium rate. Its reach is the full context window, and requests with more than 200k input tokens are included. Prompt caching multipliers and the data residency multiplier are applied on top of the resulting fast mode price.